**Surely the most expensive Claude model knows the most recent stuff? I was going to pick Claude Fable 5.2 over Claude Sonnet 5.5 for that.**

That swap wouldn't get you newer knowledge. Claude Fable 5.2 has a reliable knowledge cutoff of June 2026, the same as Claude Sonnet 5.5 and Claude Haiku 5.5. The later cutoff, October 2026, belongs to Claude Sonnet 5.6 and Claude Opus 5.6, so look at those two if recency drives your choice.

A reliable knowledge cutoff is the date through which a model's knowledge is most extensive and reliable. For Claude Sonnet 5.5, the training data cutoff falls in the same month, June 2026.